# Forum thread: "My retry logic causes a 400 on async calls"

**Question.** I run a report generator on the Claude Messages API with async tools. When `max_tokens` truncates Claude's response, I throw the response away and continue. The next request fails with `each tool_use must have a single result`. What is the link?

**Accepted answer.** An async call receives several `tool_result` blocks, and a Claude response has to sit between any two of them in `messages`. The response that you discarded was the separator. Omitting an empty response has the same effect.

Locate the two adjacent results and check which kind the older one is.

*It is the call's first running result (`status: "running"`).* If the newer result is final, keep that one only. If the newer result is running as well, remove it and hold its output until Claude has responded again.

*It is a progress update (a later running result).* Merge the pair. The one block has both outputs and the newer result's `status`:

```python
merged = {
    "type": "tool_result",
    "tool_use_id": newer["tool_use_id"],
    "status": newer["status"],
    "content": older["content"] + newer["content"],
}
```

This assumes that both `content` values are lists of blocks and that the newer result has a `status`. The same merge fixes two consecutive progress updates when no response was discarded.

*It is a final result.* Drop the newer one.

**Follow-up.** If I drop it, does Claude see that output?

**Reply.** No. Output that you drop from the request, here or to fix `was sent after the call ended`, never gets to Claude. Return it from a later tool call instead, such as a call to a tool that reports the job's status.